The `ServiceAccount` manifest below ties a Google Kubernetes Engine (GKE) workload to a Google service account, so that the workload can federate to the Claude API with a Google-signed token:

```yaml
apiVersion: v1
kind: ServiceAccount
metadata:
  name: inference-worker
  namespace: prod
  annotations:
    iam.gke.io/gcp-service-account: inference-worker@my-project.iam.gserviceaccount.com
```

Here `metadata.name` and `metadata.namespace` identify the Kubernetes account (`inference-worker` in `prod` are sample values), and the annotation's value is the address of the Google service account. The binding depends on GKE Workload Identity being enabled on the cluster.